Tomás works on a game server whose full test suite takes four minutes. Each time he tells Claude Code "run the tests", he sits and waits, although he would prefer to plan the next change.

Background tasks remove that wait. Claude Code can run long commands such as builds, test suites and dev servers in the background while the conversation continues. The catch is that Tomás has to ask for it explicitly, so the wording of the request matters. He replaces "run the tests" with:

```
run the tests in the background
```

Then he carries on with the next request right away, for example "while that runs, walk me through the auth module." The same phrasing works when he needs a build or a dev server running.